**Claude Console account passwords**

A dedicated password for a Claude Console account can't be created at this time. The Console's login screen instead offers "Continue with Google," which uses your Google email address and password, and "Continue with email," which sends a login link to your inbox. The password typed during the Google flow is your Google account's password, not one set for the Console.